For agents, strict tool use supplies something that reliable agentic systems require: guaranteed schema conformance. On the Claude API, a tool marked `strict: true` receives inputs that follow its JSON Schema when the stop reason is `tool_use`. Without that setting, wrong types or missing required fields can break the functions that an agent runs. Building agentic workflows is therefore one of the cases that call for strict mode on tools.